Ren takes part in a Model Context Protocol (MCP) working group where a dispute has hardened between Ren and a participant from a large company. Ren worries that the senior person who settles it might work for that same company.

MCP's rules for groups address this. Disputes inside a working group or interest group follow the Working Groups and Interest Groups rules, which require that the Core Maintainer designated to resolve a group dispute share no organizational affiliation with the parties. A Core Maintainer, one of the project-wide technical leaders, is therefore ruled out if affiliated with either Ren's organization or the other participant's.

Those rules also list the disputes that go straight to Core Maintainers. Ren should check that list first, because an ordinary technical disagreement in a working group is escalated to the WG Lead (working group lead) before a Core Maintainer.